Wei is reviewing a colleague's small tool server for Claude. He sends a GET request to its address, gets "Method not allowed.", and wonders whether it is broken.

That reply is intended. The colleague followed Anthropic's quickstart "Build your first MCP server for Claude", whose stateless JavaScript server, built on the MCP TypeScript SDK, receives every MCP message as a POST to `/mcp`:

```js
app.post('/mcp', async (req, res) => {
  const server = buildServer();
  const transport = new StreamableHTTPServerTransport({ sessionIdGenerator: undefined });
  res.on('close', () => { transport.close(); server.close(); });
  await server.connect(transport);
  await transport.handleRequest(req, res, req.body);
});
const notAllowed = (req, res) => res.status(405).json({ jsonrpc: '2.0', error: { code: -32000, message: 'Method not allowed.' }, id: null });
app.get('/mcp', notAllowed);
app.delete('/mcp', notAllowed);
```

`buildServer()` is the project's own function that creates the `McpServer` and registers its tool. Each request gets a fresh server and transport, and both are closed when the response closes. GET and DELETE receive HTTP 405 with JSON-RPC error code -32000.